**Keeping deep subject knowledge out of a generalist agent**

Case law and regulatory frameworks for legal analysis, or clinical trial methodology for medical research, are examples of deep context that some tasks benefit from and that would overwhelm a generalist agent. Anthropic's answer is to spread it out: each specialized agent holds the focused expertise relevant to its own responsibilities, and no single agent has all domains loaded at once. The January 23, 2026 article "Building multi-agent systems: When and how to use them" names this domain expertise specialization.